A sociology lecturer preparing a seminar asks how an AI meant to keep someone company differs from an AI that plays a part in a tale. WRTN, a consumer AI aggregator in South Korea and Japan, offers both and separates them.

Its story characters have specific storytelling roles. Its AI companions, built on Claude's conversational abilities, are meant to hold meaningful dialogue while maintaining appropriate boundaries. In Anthropic's case study, WRTN co-founder Djay Lee said the companion experiences aim to create "a new form of socialization between a human and an AI." The lecturer also notes how WRTN checks this work: the company carefully tests different models to ensure that the interactions feel natural, meaningful and safe.